"Something is broken, but I can't tell where," writes a developer whose Claude agent can no longer fetch tide tables from a marina's private server. The setup uses MCP tunnels on Claude Platform (research preview), where a request crosses several hops before reaching the MCP server that holds the tools.

A failure can sit at one of three layers, and they should be examined in sequence:

1. The outbound connection from the marina's network to the tunnel edge. The cloudflared logs are the first place to look.
2. The inner TLS session between Anthropic and the marina's proxy. A rejected certificate shows up as `tls handshake failed` in the proxy logs.
3. Routing and IP validation from the proxy toward the upstream MCP server, with messages such as `no route for host`.

The developer starts with the cloudflared logs and turns to certificates and routes after that.